"Working around a missing type checker" is one of the common mistakes listed in the CLAUDE.md guide of anthropics/anthropic-sdk-python. Contributors are told to assume that callers use a type checker, so runtime validation should not be scattered around the code. Nor should code quietly coerce a value that the types already forbid, such as reading an explicit `None` as "unset" for a parameter whose type doesn't allow `None`; that workaround is dropped. Where a wrong value would be a security problem, the code validates explicitly and rejects anything unknown.